**Q: How do I pull just the YAML header out of a slash command file in bash, and what should happen if there isn't one?**

The `validate-frontmatter.sh` example in the command-development skill's testing guide (plugin-dev plugin, Anthropic's claude-plugins-official repository) uses two `sed` calls. The first prints the lines between the `---` markers, and the second deletes the first and last lines, leaving the frontmatter fields.

```bash
FRONTMATTER=$(sed -n '/^---$/,/^---$/p' "$COMMAND_FILE" | sed '1d;$d')

if [ -z "$FRONTMATTER" ]; then
  echo "No frontmatter to validate"
  exit 0
fi
```

When the Claude Code command file has no frontmatter, the script treats that as acceptable: it prints "No frontmatter to validate" and exits with status 0.